**Q: What's the order of calls for embedding a Zoom meeting in a web page with Meeting SDK Component View?**

In the minimal architecture from the Zoom plugin's "Custom Meeting UI (Web)" guide (a partner-built plugin in anthropics/knowledge-work-plugins), the browser UI first fetches a signature from the backend. It then creates the client, initializes it, and joins the meeting, in this order:

```text
Browser UI
  -> fetch signature from backend
  -> ZoomMtgEmbedded.createClient()
  -> client.init({ zoomAppRoot })
  -> client.join({ signature, sdkKey, meetingNumber, userName, password })
```

The `zoomAppRoot` value passed to `client.init` is the DOM container for the meeting. The `client.join` call comes last and takes five fields: `signature`, `sdkKey`, `meetingNumber`, `userName` and `password`.